**RecordingClient (Zoom Video SDK for Web)**

`RecordingClient` controls cloud recording in the Zoom Video SDK for Web. The API reference in the partner-built Zoom plugin lists four methods for it, which start, stop, pause and resume a recording, and it marks the start method as a host action. Two recording events are documented: `recording-change`, with a `{state: RecordingStatus}` payload when the recording state changes, and `individual-recording-change`, with `{state, userId?}` for individual recording.

```
startCloudRecording()   → ExecutedResult   // host
stopCloudRecording()    → ExecutedResult
pauseCloudRecording()   → ExecutedResult
resumeCloudRecording()  → ExecutedResult
```